On Monday morning, a property-management company's reporting script starts failing. Its call to the Compliance API's Security posture endpoint worked on Friday and now returns 404, although nobody changed the code.

One cause to check is whether someone turned off the Security posture page in claude.ai. The command is **Turn off Security Center**, found in the actions menu at the end of the page's header row. After the page is turned off, the Security posture endpoint returns 404 for the organization until the page is turned on again.

To check, a member with access opens **Security posture** under **Organization settings** and looks for the message **Security Center is off**. An Owner, a Primary owner, or a member whose custom role has **Owner access** can then select **Turn on**. In that situation the fix lies on the page, and the script needs no change.